**Q: What do user profiles on the Claude API actually get me?**

They let Anthropic separate traffic that would otherwise all arrive under your organization. With a user profile for each end customer (a customer who uses Claude through your product or platform), Anthropic can distinguish that customer's API traffic from two other things: your own company's usage, and the traffic of your other end customers.

The practical result concerns enforcement. A restriction or a ban can apply to a single user profile instead of your whole organization. For example, if you serve many end customers and one customer's usage draws a restriction, it can be placed on that customer's profile.